**Q: Some Claude Enterprise data apparently stays under Anthropic's encryption key even after we bring our own. Do the features behind that data get shut off?**

No, they keep working. With customer-managed encryption keys (CMEK) on Claude Enterprise, certain data is encrypted with Anthropic's key instead of yours. Examples are Cowork **Global instructions**, users' account data, and cached lists of skills from connectors. The features that store this data remain available to members. The single exception is the standalone Claude Design app, which is retired.

A feature being usable in your CMEK organization therefore doesn't prove that your key protects everything it stores. You can turn off some of these features in **Settings**, though not all of them.